**I remember Claude Code switching off subagents spawning their own subagents. That's still the default in 2.1.219, right?**

No, that default lasted only briefly. Claude Code 2.1.217 did stop subagents from spawning nested subagents by default, and it pointed to the `CLAUDE_CODE_MAX_SUBAGENT_SPAWN_DEPTH` environment variable for anyone who wanted deeper nesting. Two versions later, 2.1.219 raised the default nesting depth from 1 to 3, so subagents could once again spawn nested subagents without any configuration.

To disable nesting on 2.1.219, set the same variable to 1:

```
CLAUDE_CODE_MAX_SUBAGENT_SPAWN_DEPTH=1
```